**Is there a way to give Claude access to thousands of internal functions without stuffing every schema into its context?**

Yes. Claude Platform has a feature for this called the tool search tool. Your tools form a catalog that Claude can search, and only the tools it turns out to need are loaded into the context window. Discovery happens on demand, during the request, instead of all definitions being loaded up front. This approach is meant for libraries of hundreds or thousands of tools. You still send every definition in the `tools` array, with `defer_loading: true` on the ones that should wait until Claude finds them. The feature is stable and works on Claude 4.5 and later models, such as `claude-opus-5-6`.